Files turn up in both types of Claude organization, but at different depths. When they sit directly beside chats, projects, and members, the container is a Claude Enterprise organization. When they sit with batches and limits inside a workspace, and the organization around that workspace holds service accounts and Developer API keys, the container is a Claude Console organization.